The server that a podcast-production company rents has no monitor and no graphical desktop. Its developer wants Claude to operate a windowed audio-tagging program there and wonders what Claude could look at or click on.

Two pieces of the sandboxed Linux environment for Claude's computer use tool (`computer_toolset_20260801`) answer this. The first is the virtual display, a virtual X11 display server using Xvfb. It renders the desktop interface that Claude receives as screenshots and controls with mouse and keyboard actions such as `left_click` and `type`. The second is the desktop environment, a lightweight UI running on Linux with Mutter as the window manager and Tint2 as the panel. It gives Claude a consistent graphical interface to work in.

The developer's application runs Claude's calls against that virtual display and sends back an image for each `screenshot` or `zoom` request.